**Q: What happens in Claude for Manufacturing when Infor M3 can't supply one of the inputs a skill needs? Does the whole thing switch over to exports?**

Only the missing input falls back. Each Claude for Manufacturing skill already has a fallback for an input when the ERP is not connected, and it is told to use that fallback for the one input M3 lacks. Every other ERP input still comes from M3, and the output must say which input fell back and why.

When an M3 tool call returns an error, the skills are told to tell the user and fall back to a file export. One message is read differently: "Record does not exist" from a list call means none found, and it is reported as empty.